**Per-message effort is just a tuning knob, so it shouldn't restrict which backup models I list. Right?**

It does restrict them. Per-message effort is a `system` message, which puts it under the rule for mid-conversation changes. In server-side fallback (beta on the Claude API), a request with mid-conversation changes needs every model in its `fallbacks` list to support `system` messages. Claude Sonnet 5 doesn't support them, so it can't be listed on such a request.

Claude Opus 4.8 behaves differently: it ignores per-message effort and raises no error. If an attempt lands on that model, the effort you set for the message has no effect.